**During code review I flagged `managed-agents-2026-04-01` as a leftover version stamp we could strip out of our worker service. My teammate objected. What does it actually do?**

Your teammate is right to keep it. That string is a beta header value on the Claude API. Beta headers give a developer access to experimental features and new model capabilities before those become part of the standard API. This one is required for self-hosted workers in Claude Managed Agents, the processes that claim sessions from a queue and run their tool calls. Prebuilt self-hosted workers are in beta on every model, on both the Claude API and Claude Platform on AWS, so your service still needs the value exactly as written.